Retrieval-augmented generation (RAG), as applied in the Claude Cookbook guide "Classification with Claude" (May 19, 2024), supplies a classifier with examples chosen for each query. Embeddings of the labeled training data are stored in a vector database, which can retrieve them efficiently. For a given query, a similarity search finds the most relevant training examples. Adding those examples to the prompt gives the model, `claude-haiku-5-5` in the guide's Python code, additional context and improves the accuracy of its classifications.